# Decision guide: verdicts in the tres-rollup-review skill

The `tres-rollup-review` skill in the TRES Finance plugin for Claude Code vets rollup rules in two modes. Mode A is a pre-create gate that the `tres-rollup-rules` skill invokes on its candidate rules. Mode B is a standalone review of submitted or pending rules. The questions below show how findings turn into results.

**Did the preview return a `subTransactionCount` of 0?** The count comes from the `subTransactionRollupRulePreview` query. Zero means DROP in Mode A and a blocking flag in Mode B, worded "matches 0 sub-txs as configured". Claude is told to name the filters responsible; frequent causes are `minAmount > maxAmount`, an identifier on the wrong direction and an inverted date range.

**Does another rule cover the same ground?** Check 2 looks for an Active or Pending rule, or another candidate, sharing `internalAccountId`, `assetId`, `platform` and `balanceFactor`, with intersecting dates and non-disjoint filters. The outcome is only a note giving the other rule's name and id and up to 3 example transaction hashes. Overlap alone never leads to a DROP or a forced split.

**Should the configuration be validated separately?** No such check exists in the skill. The create mutation already enforces date order, identifiers on the wrong direction, mutually exclusive prefixes and bad `cutoffTime`, returning blocking `validationIssues`. A start date chosen to clear a locked period counts as a good use, with the end date left open.

**How is the result written?** Mode A returns one line per candidate to `tres-rollup-rules`, plus overlap notes:

```
<#> <name>: PASS (<subtx>/<tx> sub-txs)
DROP — <reason>
FIX — <change>
```

Mode B gives each rule its own findings block: a flat bullet list with concrete evidence, skipping checks that found nothing but always keeping the impact line.